Because the record of what was said to or by a client, and when, forms part of the client file, Anthropic's `legal-clinic` plugin for law school clinics treats rewriting it as defeating its purpose. A mistake or an unclear point in an earlier entry is therefore handled with a fresh entry that refers back to the earlier one, which itself stays unedited. This append-only retention rule applies to the per-case `log.md` communication logs in the plugin's `client-comms/` folder.